**Q: A subagent in my Claude Code session used `SendMessage` to ask another session something, and the subagent never got the answer. Where did the reply go?**

Look in the parent session's conversation. When a subagent, meaning a worker running inside your session, sends a message to a different session with `SendMessage`, any reply is delivered to the parent session's conversation and not to the subagent that sent it.

Claude Code 2.1.248 (August 27, 2026) changed the result of such a `SendMessage` call to state this, so the result the subagent gets back notes where a reply will land. If your workflow depends on the other session's answer, plan for the parent conversation to receive it instead of having the subagent wait.